**With Send file content off, is `content` dropped from the Inference hooks file frame?**

No, it stays. File frames, sent to your AI security server under the file checks beta (Claude Enterprise, **Check files** on), always include two objects inside `file`. `sensitivity_labels` reports what Anthropic found when searching for labels, and `content` holds either the file or the reason it was withheld. With **Send file content** off, those two fields look like this:

```json
{
  "sensitivity_labels": {
    "type": "found",
    "labels": [
      {
        "type": "mip",
        "label_id": "33333333-3333-3333-3333-333333333333",
        "entra_tenant_id": "44444444-4444-4444-4444-444444444444"
      }
    ]
  },
  "content": {"type": "not_sent", "reason": "not_enabled"}
}
```

Here `mip` marks a Microsoft Purview Information Protection label, which your policy can evaluate without the file's bytes.